An allotment-gardening calendar app has a small shell script, run on the developer's workstation, that needs a bearer token before it can send a request to the Claude API. The developer already signs in through `ant`, the Claude Platform command-line tool, and would like the script to use that same sign-in.

The command `ant auth print-credentials --access-token` does this job. It prints the access token of the active profile. If the token has expired or is close to expiring, the command refreshes it before printing, so the script needs no renewal logic of its own.

```bash
TOKEN=$(ant auth print-credentials --access-token)
```

The script then sends the value in the header `Authorization: Bearer $TOKEN`, and any other HTTP client can use it the same way. The token does not belong in `x-api-key`, which is only for API keys. A job running in CI should use Workload Identity Federation instead.